`claude_code_review_level` reports the default level for Claude's code reviews in an organization. The Compliance API returns it as a `type: "string"` setting from `GET /v1/compliance/organizations/{organization_id}/settings`, and the levels are `low`, `medium` and `high`. The default covers repositories that do not have their own review level, so a repository with its own level is not described by this value.

```json
{
  "type": "string",
  "name": "claude_code_review_level",
  "value": "medium"
}
```